Permission prompts can multiply once a Claude Agent SDK application launches more than one subagent, since every subagent may request approval for its own tool calls independently. One remedy is to configure permission rules, which carry down from the parent conversation to its subagents. The other is a callback that runs before each matching tool call and approves chosen tools automatically, registered on the `PreToolUse` event.